Kwame handles vendor contracts for a consumer app. His company is the one sending out data terms, so he suspects that setup questions written for service providers won't fit his work.

The cold-start interview of the privacy-legal plugin (Anthropic's claude-for-legal repository) covers his side too. For a controller, meaning a company with its own users and its own purposes that sends a DPA (data processing agreement) to vendors, it asks the processor questions again: "Same questions, opposite polarity." The topics include audit rights, breach notification, subprocessor approval, data location and deletion on termination, but Kwame states what his company requires from vendors.

The interview also asks for the one thing in a DPA that makes him say no: "What's the term that's an automatic reject?" These positions feed `/dpa-review`.